`approve()` in the Claude Managed Agents confirmation pattern is a function the developer writes, not an SDK method. It asks a person or applies the application's own rule, and it should deny when unattended. Its answer becomes the `result` of a `user.tool_confirmation`. TypeScript, beta API:

```ts
for await (const event of stream) {
  if (
    (event.type === 'agent.tool_use' || event.type === 'agent.mcp_tool_use' || event.type === 'agent.custom_tool_use') &&
    event.evaluated_permission === 'ask'
  ) {
    await client.beta.sessions.events.send(session.id, {
      events: [{
        type: 'user.tool_confirmation',
        tool_use_id: event.id,
        result: (await approve(event)) ? 'allow' : 'deny',
      }],
    })
  }
}
```